**Content and caching limits of `clear_at` system messages**

A turn-scoped system message in the Claude API, marked `"clear_at": "next_user_message"` under the beta `mid-conversation-system-clear-at-2026-08-21`, has two limits. It carries `text` content only, and it takes no `cache_control` marker, the field that sets a prompt-cache breakpoint. The breakpoint belongs on the user turn immediately before the turn-scoped message.

```text
user turn                  <- cache_control goes here
system message (clear_at)  <- text only, no cache_control
```